`effort`, tool descriptions and the system prompt are levers that an example eval hill-climbing approach tries in its early rounds, to learn where a Claude-powered app has headroom. Hill-climbing here means changing the codebase and rerunning a fixed eval repeatedly. The same approach limits which edits earn a round: only those large enough to show above the eval's noise floor, the level under which a score difference can't be told from noise. A rewritten section or a new rule qualifies, and a reworded line does not.